**Team policy: when a Claude API effort setting expires**

*Scope.* This policy applies to every service that sends `output_config.effort`, the Claude API parameter that scales thinking and tool-call depth on the models that expose it. A sweep means running a fixed sample of requests at several effort levels and scoring the outcomes.

*Rule 1: a result belongs to one workload on one model.* A level chosen for the ticket classifier says nothing about the code-fix agent, and a level chosen on one Claude model is not evidence about another.

*Rule 2: preserve the means to repeat the test.* The sample requests and the outcome check stay at the location named in the sweep report.

*Rule 3: three events require a new sweep.* They are a model migration, a major prompt change, and a shift in the workload.

*Rule 4: levels are not carried across a migration.* Default effort differs by model, and the tokens allocated behind a given level name can change from one model to the next. The new sweep therefore starts at the new model's own default, not at the old configuration value.

*Rule 5: validate levels against `thinking`.* Before the sweep, check which effort levels the model accepts with the `thinking` setting that the service sends. Some settings reject the top levels with a 400 error, and the bare list of supported levels does not reveal this.

*Rule 6: effort precedes model choice.* A proposal to change models in order to cut cost must include an effort sweep of the current model on the project's eval, provided that the model exposes effort.